**I just added the Jitter connector to Claude and I'm staring at an empty prompt box. What sorts of things do people ask it to do?**

The Jitter connector's listing in the Claude marketplace suggests five kinds of request for the motion design platform:

- **From brief to content:** turn a product launch brief into 3 animated social posts.
- **On-brand creation:** use your brand guidelines to build an animated announcement for a new feature.
- **Content at scale:** "Create 5 variations of this campaign with different headlines and calls to action."
- **Repurposing content:** adapt a product launch animation into square, vertical and widescreen formats.
- **Iterating on existing work:** find a file such as Launch Campaign and make its animations more dynamic.